**Q: What goes under Risk & Scenario Analysis in the portfolio-rebalance-review drift template?**

The template, part of Anthropic's Claude for Financial Advisors plugin, lists three parts, and each can be omitted on its own.

**Volatility & risk drivers** gives volatility and the drivers the analytics platform reported. Relative risk is the active leg the platform returned, never two volatilities subtracted.

**Stress test impact** lists scenarios worst first, each as a fraction and in currency. These are hypothetical shocks on current holdings, not a forecast.

**Allocation vs. closest model** shows the platform's nearest match with name, equity split, risk profile and link. It is the platform's match, not a judgment that the household's split is right.